An application that records how much a budget-paused Claude Managed Agents session spent can take the figure straight from the stream. The pause itself is announced by `session.status_idle` with the stop reason `budget_reached`, meaning that the spend cap was hit and only a changed or removed `budget` will resume the session. The final cost comes one event earlier, directly ahead of that idle, in `session.usage`.